The build-connector skill in Anthropic's Small Business plugin tells Claude to ask which subscription plan the owner is on before building a connector. Its reason is that API access is frequently gated to higher subscription tiers. The failure it describes is reading the docs, building the connector, and discovering only at test time that the token endpoint returns 403, the HTTP status code for a refused request.